**Q: I'm new to all this. I think the `3d-print-designer` piece of Claude's 3D Print Designer plugin is aimed at practical things like hooks and knobs. Have I got that right, and would asking for a stand count?**

That's right, and a stand is one of its named examples. The `3d-print-designer` component is meant for use when someone needs a functional part for a 3D printer and describes it in words. Its description lists a bracket, box, holder, stand, hook, spacer, knob or adapter as examples of such parts. It also applies when someone asks for an STL or 3MF file of one of these parts, which are the two file formats the plugin provides for a 3D printer.